# How to Write the Introduction of a Claude Cookbook

These steps follow the style guide of the cookbook-audit skill in the anthropics/claude-cookbooks repository, which sets out how a cookbook notebook should open.

1. **Choose the lead.** Start from a problem or from a value. The guide rules out opening with the machinery being built, since the introduction exists to frame the problem solved and the value delivered.
2. **Hook with the problem** in 1-2 sentences.
3. **Say why it matters**, again in 1-2 sentences.
4. **List what the reader will be able to do** as 2-4 bullet points that serve as learning objectives.
5. **Optionally add one sentence** on the broader applications that the notebook unlocks.
6. **State the objectives upfront and plan to return to them.** The guide asks for Terminal Learning Objectives (TLOs) and Enabling Learning Objectives (ELOs) at the start, mapped back in the conclusion, because doing so creates a learning contract with the user.

The guide supplies a fill-in template for this part of the notebook:

```
## Introduction

[2-3 sentences: What's the problem? Why is it hard/important?]

[1-2 sentences: Why solving this problem matters / what value it unlocks]

**By the end of this cookbook, you'll be able to:**
- [Action verb] [specific capability] [context/constraint]
- [Action verb] [specific capability] [context/constraint]
- [Action verb] [specific capability] [context/constraint]
- [Optional 4th point for advanced outcome]

[1-2 sentences: How this pattern extends to other use cases]
```

Each objective in the template begins with an action verb, names a specific capability, and ends with a context or constraint. A fourth bullet is optional and is meant for an advanced outcome. The template's last lines explain how the pattern carries over to other use cases.